Someone who wants to use legal skills built by the community has three jobs to do: locate the skills, judge them, and install them. The Claude marketplace lists a plugin that handles all three, and it puts a security review gate in front of the user's environment so that nothing is added before that review. The plugin is called Legal Builder Hub, and its page is claude.com/marketplace/plugins/legal-builder-hub.